**Does deleting an environment return an empty 204?**

I'm mocking the Claude API for unit tests, and I set the environment delete route to answer 204 with no body, as lots of REST APIs do. Is that accurate?

**Answer:** No, your mock should change. A successful request to the beta Delete Environment endpoint, `DELETE /v1/environments/{environment_id}`, comes back with HTTP 200 and a JSON body confirming the deletion. A realistic fixture looks like this:

```json
{
  "id": "env_011CZkZ9X2dpNyB7HsEFoRfW",
  "environment_id": "env_011CZkZ9X2dpNyB7HsEFoRfW",
  "type": "environment_deleted"
}
```

Keep `id` and `environment_id` identical in the fixture, because the real API always gives them the same value. Point your assertions at `type` and `environment_id`, as `id` is deprecated.